**My hook compares HEAD against `origin/*` refs, like after a normal `git clone`, but they're missing in sessions on our self-hosted Claude Code runner. What does the checkout look like?**

The runner's default checkout is init+fetch, so only `FETCH_HEAD` exists and there are no `origin/*` remote-tracking refs. Those refs appear in clone-based checkouts. After checkout, the runner creates the session's outcome branch, and the Claude Code session starts on it. A custom setup that skips creating that branch can leave the session on a detached HEAD. A script that runs in self-hosted environments (public beta on Team and Enterprise plans) should allow for each case. The reference `Stop` hook script does so by counting commits on HEAD not reachable from `FETCH_HEAD` or any `origin` ref.